In a saved-requests collection for a catering quote builder, the entry that follows the whole conversation works. A developer duplicates it, inserts `/threads/` and a thread ID in the middle to follow the menu-pricing subagent, and the copy returns 404.

The two stream URLs in Claude Managed Agents (beta) end differently. The suffix `/events/stream` belongs to the session level only, and a thread's stream has no `events` segment:

```
GET /v1/sessions/{id}/events/stream                   session level
GET /v1/sessions/{sid}/threads/{tid}/stream           one thread
GET /v1/sessions/{sid}/threads/{tid}/events/stream    does not exist
```

The duplicated entry has the third form, so removing `/events` repairs it. The same 404 appears when the path is right but the session or thread ID is wrong. It also appears when the request carries no managed-agents beta header, since the thread endpoints don't exist without it.